Claude's vision feature, which accepts images as input, supports these models:

- Fable: `claude-fable-5-2`, `claude-fable-5-1`, `claude-fable-5`
- Mythos: `claude-mythos-5-2`, `claude-mythos-5-1`, `claude-mythos-5`, `claude-mythos-preview`
- Opus: `claude-opus-5-6`, `claude-opus-5-5`, `claude-opus-5`, `claude-opus-4-8`, `claude-opus-4-7`, `claude-opus-4-6`, `claude-opus-4-5-20251101`
- Sonnet: `claude-sonnet-5-6`, `claude-sonnet-5-5`, `claude-sonnet-5`, `claude-sonnet-4-6`
- Haiku: `claude-haiku-5-5`, `claude-haiku-4-5-20251001`

That makes twenty model IDs across five families, and the feature's status is stable.